SSH sessions in Claude Desktop's Code tab reached general availability, as Anthropic announced in the claude.com changelog under the title "SSH sessions in Claude Desktop are now generally available." The entry lists its surface as Desktop and its department as Engineering. The feature lets a person run Claude Code on a remote machine that they manage, working from the Code tab of the Claude Desktop app.